One extra argument is enough for Ruby code to receive a typed object from the Claude API, shown here with Claude Opus 5.6:

```ruby
client = Anthropic::Client.new

class ContactInfo < Anthropic::BaseModel
  required :name, String
  required :plan_interest, String
end

message = client.messages.create(
  model: Anthropic::Model::CLAUDE_OPUS_5_6,
  max_tokens: 1024,
  messages: [{ role: "user", content: "John Smith is interested in the Enterprise plan." }],
  output_config: { format: ContactInfo }
)
contact = message.parsed_output
```

Schema work falls to the Claude Ruby SDK, which builds a JSON schema from the class and transforms it. The parsed answer lands in `parsed_output`. The argument that enables these JSON outputs on the `create` call is `output_config: { format: ContactInfo }`.